A contractor maintains a note-taking bot for a law school's Zoom study groups. Sometimes it never gets into a meeting, and sometimes it drops out midway, and he wants the code to notice both. The RTMS SDK quickstart in the partner-built Zoom plugin (anthropics/knowledge-work-plugins) gives an error-handling pattern for the `@zoom/rtms` client, which receives meeting media:

```javascript
client.onJoinConfirm((reason) => {
  if (reason !== 0) {
    console.error(`Join failed with reason: ${reason}`);
    // Handle error
  }
});

client.onLeave((reason) => {
  console.log(`Left meeting with reason: ${reason}`);

  // Cleanup
  clients.delete(streamId);

  // Optionally reconnect
  if (reason === /* unexpected disconnect */) {
    setTimeout(() => reconnect(), 2000);
  }
});
```

Any `reason` other than 0 in `onJoinConfirm` counts as a failed join. On leaving, the stream's client is removed from `clients`, a map keyed by stream ID. Reconnecting after an unexpected disconnect is optional, and the example waits 2000 ms. The comparison holds a placeholder comment, which he must replace with a real value.